`storage_bucket_required` and `storage_not_approved` are two errors that a platform may see on Enterprise Frontier Safeguards (EFS, in beta) requests to Claude Models on Google Cloud (Google managed). The first points at project setup: confirm that the bucket for the request's region is active and that EFS is turned on for the project. The second points at the end customer: confirm that the request names a user profile that is active. Because a new profile can take a minute or more to reach Google Cloud, timing may explain the second error.